**The Research Desk's weekly memo agent starts from a blank slate and goes straight to hunting for new filings, right?**

No. In the Research Desk, Anthropic's workshop sample for Claude Managed Agents in anthropics/cwc-workshops, the weekly memo prompt `memo_task.md` has the agent consult the desk memory before it checks for new filings. The desk memory is the shared memory store into which the desk's analysts write what they learned. Step 2 of the prompt reads:

```
Read the desk memory under `/companies/` to see what the desk already knows and which filing each note covers.
```

The filing check follows in step 3, which asks whether each watchlist company has filed a new 10-K or 10-Q since the desk's note.